**Q: New to Claude Code. Where do I set up a hook, and what do I have to specify?**

Open your `settings.json` and edit it directly. A hook, which is a command Claude Code runs at a set point in its lifecycle, has three ingredients:

1. An **event**, the moment at which it fires, such as `PostToolUse`.
2. An optional **matcher**, which limits the hook to particular tools.
3. A **command** to run.

This example uses all three and needs `jq` installed:

```json
{
  "hooks": {
    "PostToolUse": [
      {
        "matcher": "Edit|Write",
        "hooks": [
          {
            "type": "command",
            "command": "file=$(jq -r '.tool_input.file_path') && npx prettier --write -- \"$file\""
          }
        ]
      }
    ]
  }
}
```

Here the event is `PostToolUse`, the matcher picks the Edit and Write tools, and the command runs Prettier.